The Rootly MCP server gives MCP clients, meaning the applications that connect to an MCP server, access to the Rootly incident management platform. Its Claude marketplace listing names four such clients: Claude, Cursor, Windsurf and Gemini. The listing adds "and others" after those names, so the four are examples and the server is not limited to them.